**The AI-native SDLC: why Claude Academy's playbook exists**

The software development lifecycle (SDLC) is the process that carries software from an idea to production. Most organizations run some version of the same six stages: planning, design, building, testing, deploying and maintaining software.

AI has changed one part of this lifecycle faster than the rest. Organizations have started using AI to write code at a speed that was unthinkable a year earlier, yet the processes surrounding that code have not changed at the same pace. Claude Academy's AI-native SDLC playbook is a response to this gap.

The playbook describes two ends of a spectrum. At one end is the traditional SDLC, and at the other is the AI-native SDLC, supported by Claude. Most organizations sit somewhere between them.

Planning shows how far apart the two ends are. In the traditional SDLC, a committee gathers requirements, workshops and sign-offs distill them, and someone writes them up by hand. In the AI-native SDLC, Claude synthesizes pain points straight from their sources and captures them in a file called intent.md. That file serves two audiences, since it is both human readable and machine actionable.

The core of the playbook is its plays, each of which covers a change and how to implement it. They are grouped under six stages named Plan, Design, Build, Test, Deploy and Maintain. These stages are non-linear, and taken together they cover the complete lifecycle. The change to planning described above has its own play in the Plan stage, called "Capture as intent.md."